Given a proxy at `proxy.example.com` on port `8080`, an application using the Anthropic Java SDK can name it directly in code instead of relying on the JVM's proxy settings. HTTPS requests are carried by the HTTP proxy type too. A password requirement means one more builder call, `proxyAuthenticator()`. The hostname and port are wrapped in a `java.net.Proxy` and passed to `proxy()`.

```java
Proxy proxy = new Proxy(
    Proxy.Type.HTTP,
    new InetSocketAddress("proxy.example.com", 8080));

AnthropicClient client = AnthropicOkHttpClient.builder()
    .fromEnv()
    .proxy(proxy)
    .build();
```